# Briefing: scheduled deployments and vault environment variables in Claude Managed Agents

Anthropic announced two additions to Claude Managed Agents together, and released both in public beta on the Claude Platform. One lets an agent run on a schedule. The other gives an agent secure access to CLI (command-line) tools and other services that require authentication.

**Scheduled deployments.** A scheduled deployment runs a Claude Managed Agent on a cron schedule, meaning a recurring timetable. Whenever the schedule fires, the agent opens a new session and completes its task. The developer does not have to build a scheduler or host one.

**Environment variables in vaults.** A vault is secure storage for the environment variables and credentials that a Claude Managed Agent needs. When the agent runs, it reaches secrets such as API keys in the form of environment variables. That allows it to authenticate CLI tools and other services with no credentials hardcoded into its prompts or code.

**Where CLIs fit.** Claude Managed Agents have three ways to connect to external systems: direct API calls, CLIs and MCP. A CLI lets the agent drive an existing command-line tool directly through a shell, and Anthropic describes this route as a fast, lightweight integration path. Environment variables in vaults supply the credentials that such tools need in order to make authenticated calls.

The two features address different questions. Scheduled deployments determine when an agent starts work on recurring tasks, and vaults determine how it authenticates to the tools and services it uses during that work.